A system prompt for an agent in the Claude Managed Agents beta can run to 100,000 characters, and that text goes in the optional `system` field. A summary of the agent is capped at 2048 characters and goes in `description`, which may also be omitted. The label of 1 to 256 characters is mandatory and is sent as `name`. Together with `model`, it makes up the smallest valid CreateAgent body:

```json
{ "name": "Triage bot", "model": "claude-opus-5-6" }
```